Marketing Brain - SaaS, eCommerce & Sales, the Claude marketplace plugin published by Poptin, gives its users two founder perspectives that are simulated by AI. These perspectives are inspired by the public work of Tomer Aharon and Gal Dubinski. Poptin's listing adds a plain caveat about the two men: "The founders don’t participate."